**Why a JWT library's defaults may not cover Claude Tag tokens**

A library can accept a token without ever looking at who issued it or where it was meant to go, since most JWT and OIDC libraries examine those two values only after being configured for them. An engineer whose service receives Claude Tag requests through Federated agent access should still pick a maintained library for the service's language, then confirm the coverage check by check. The full list is signature, issuer, audience, expiry and subject. These are the five checks for verifying Claude Tag's identity token.